Choosing **Block the request** as failure handling gives no protection against an outdated AI security server in Claude Enterprise's Inference hooks. The protocol has servers allow frame types they don't recognize, so one that knows nothing about file frames (the per-file messages of the beta file checks) normally answers `allow`, and such a server lets through every file. The order of work therefore matters: update the server with rules for the file frame, and only then enable the **Check files** switch.